So that an owner has a single thing to read, Claude is told to combine the recurring report and the short snapshot of business context into one briefing. Sending the report pack in one message and the business pulse in another is ruled out. The instruction comes from the report-pack skill, which is part of Anthropic's Small Business plugin and chains `report-builder` with `business-pulse`.